Priya, who administers her team's repositories, wanted to adjust how Claude Code behaved in a task she had started at claude.ai/code. She typed `/config`, expecting the panel she knew from the terminal, and landed on a settings page.

That is the intended behavior. In a Claude Code cloud session opened in the browser at claude.ai/code, `/config` opens **Settings > Code**.

Changing a setting for the cloud session itself takes one of two routes. The first is to set an environment variable on the cloud environment, the saved configuration that controls network access, environment variables, and setup scripts for sessions. The second applies only in a session that reads the repository's `.claude/settings.json`: there, Priya can commit the key to that file as an alternative to the environment variable.